Last quarter a colleague wrote notes on agreeing to Anthropic's safeguards terms for a podcast-editing product on Claude Platform on AWS. An admin at the same company now hopes to reuse those notes for a captioning product on Claude Models on Google Cloud (Anthropic managed).

The notes cover only the shared beginning. On both platforms, accepting the Enterprise Frontier Safeguards (EFS) terms starts when an admin opens the Claude Console's Grants or Programs page and clicks **Open Verification Portal**. After that, each platform has separate instructions: "Accept the terms on Claude Models on Google Cloud (Anthropic managed)" and "Accept the terms on Claude Platform on AWS". For the captioning product, the admin follows the Google Cloud set. The AWS set applies to the podcast editor. On either platform, the Anthropic account team provides the setup steps that come after the terms.